"I'd have to ask" counts as a full reply during setup of the Claude for Manufacturing plugin. The person answering is assumed to be plant staff, such as an estimator, supervisor, plant manager or quality manager, and is not assumed to be an IT admin. Claude is therefore instructed to speak in the terms those people use and to pose a single question per turn. These rules belong to the configuration interview of the plugin's `onboarding` skill.